A developer who helps a dental practice with its tools is reading through Anthropic's Small Business plugin. He wants to know where the calculations behind the practice's recurring report happen, and whether the skill that delivers the report does its own math.

It does not. The report-pack skill, which delivers an owner's recurring report on a schedule, tells Claude not to rebuild report logic inside report-pack. That work belongs to a separate skill, `report-builder`, which owns the spec (the definition of what the report contains), the math and the workbook. In its first step, report-pack invokes `report-builder` with the owner's description of the pack or the name of a saved one, and gets back a chat summary, an XLSX workbook and a saved definition. To change what the pack tracks, the practice owner says "build me a report," which runs `report-builder`.